**Q: We're only running the "Let Claude approve when Code Review passes" policy in observe mode, and our Code Review settings ask for very few reviews. That's basically free, isn't it?**

No, and both assumptions need correcting. This Claude Approvals starter policy can start a billed Code Review at each push to a GitHub pull request. Observe mode, where the **Claude Approvals** check shows what the policy would decide and normally counts as passing, is billed as well.

Your Code Review settings don't hold the number down either. If they ask for fewer reviews than the policy does, the policy adds to them. The model runs that a policy starts are paid for with your Claude organization's usage credits, and billing can begin once `.claude/approvals.yml` is on the default branch.